**Zoom Docs in the classic OAuth scopes**

The Zoom plugin is a partner-built Claude plugin for planning, building and debugging Zoom integrations. It lives in the anthropics/knowledge-work-plugins repository on GitHub. Its file `partner-built/zoom-plugin/skills/oauth/references/classic-scopes.md` catalogs Zoom's classic OAuth scopes, the named permissions that a Zoom app works under, and pairs each scope with a short description and its associated APIs. The file credits Zoom's developer page https://developers.zoom.us/docs/integrations/oauth-scopes/ as its origin.

Ten scopes appear under the Docs category: `docs:delete`, `docs:delete:admin`, `docs:read:admin`, `docs:write:admin`, `docs_file_uploads:write`, `docs_file_uploads:write:admin`, `docs_import:read`, `docs_import:read:admin`, `docs_import:write` and `docs_import:write:admin`. They fall into three families.

The first family handles basic file information. `docs:read:admin`, described as "Get basic info of the file", is associated with listing all children of a file and getting a file's metadata. `docs:write:admin`, described as "Edit basic info of a file", is associated with creating a new file and modifying a file's metadata.

Deletion forms the second family. `docs:delete` and `docs:delete:admin` each have a single associated API, "Delete a file". That API is absent from the list for `docs:write:admin`, so the reference treats removing a file as a permission separate from creating or editing one.

The third family concerns bringing content into Docs, and every scope in it has both a plain and an `:admin` form. `docs_file_uploads:write` creates a file upload for docs import or attachments. `docs_import:write` creates a new file by import. `docs_import:read` gets the file import status. The `:admin` counterpart of each lists the same API as the plain scope.